**Q: I'm new to this and want to come prepared. What will Claude ask me when I run `/synthesize-research`?**

During its first step, gathering inputs, the synthesize-research skill from Anthropic's product-management plugin tells Claude to ask you four things:

- What type of research is it? The skill lists interviews, surveys, usability tests, analytics, support tickets and sales call notes.
- How many sources or participants are there?
- Are you investigating a specific question or hypothesis?
- What decisions will the research inform?

To prepare, count your participants, write down any hypothesis you are testing, and know which decision the results are meant to support.